Ahead of a quarterly software review, the owner of a hospital supplier's Claude Enterprise plan wants a report showing every outside app that employees have logged in to using their Claude accounts. He has been clicking around his admin view looking for an export.

He won't find one. With signing in to other apps with Claude, a beta feature, owners on Team and Enterprise plans don't see a list of the apps that users have signed in to. The link between an app and a Claude account belongs to the user rather than to the organization. For his review, he can record what any such app receives: an ID, when and how the user last logged in to Claude, and, if the app asks, the user's name and email address.